**Our Claude Tag admin needs to swap a credential and add a plugin in a Bundle this week. Must we schedule time with read-only mode off?**

There's no need. A Claude Tag Bundle holds things such as instructions, repositories, plugins, credentials, and domains, and people edit them in claude.ai. With read-only mode on, an organization owner or a Claude Tag admin can still create Bundles and change what they hold. Some other people can make limited changes too.

Keep the consequence in mind: these edits can affect what Claude can use in a channel, so the mode doesn't fully lock the access that Bundles give. Read-only mode is part of the Claude Tag API, a beta limited to Claude Enterprise organizations.